Claude Opus 4.7 incurs reasoning overhead on every user turn in Claude Code, according to Anthropic, so Anthropic advises cutting the number of interactions that a task requires. Users can batch their questions and supply the context that the model needs to keep moving. The same April 16, 2026 guidance suggests setting up notifications for completed tasks: a user can ask Claude to play a sound when it finishes, and Claude can create its own hook-based notifications.